Orbit by Postman API and MCP Server is a plugin listed in the Claude marketplace. Its job is API discovery: it lets users find APIs through Postman Orbit. The marketplace listing describes Postman Orbit as "an agent-friendly search API designed for AI-powered app design," and that characterization is the listing's own wording.